Five operations for groups and six for users make up a total of 11, served from only 4 path templates. Those two sets correspond to 2 tags, named Group (5 operations) and User (6 operations). The figures come from the coverage table and tag index in `scim2.md`, the Zoom Plugin's endpoint inventory in Anthropic's knowledge-work-plugins repository, and they describe the Zoom SCIM2 API.